Claude Opus 5.5 has the feature set of Claude Opus 5, yet four Claude API behaviors differ in ways that break existing code:

1. Thinking can't be disabled. Effort is the only control, and its default is `medium`.
2. A forced `tool_choice`, which compels a tool call, returns a 400.
3. Thinking blocks are tied to the model and to the conversation.
4. Computer use needs the `computer_toolset_20260801` toolset.